One use of the Claude API's `anthropic-workspace-id` response header is accounting. The ID in it confirms the workspace whose usage, cost and rate limits the request counted toward. That ID can then be compared with the `workspace_id` field in rows from the Usage and Cost Analytics API. The comparison holds for the default workspace as well, since those rows carry the same ID for it that the header does.